**My ingestion script flattens Managed Agents webhook JSON into one row, and two keys called `id` collide. Can I just keep either one?**

They mean different things, so choose deliberately. The top-level `id`, which looks like `whe_9d5c1f7e...`, names the event. It matches the `webhook-id` header, stays the same on every retry, and is your deduplication key. The nested `data.id` holds the ID of the resource, such as `session_01XYZ...` in a session webhook, and it is deprecated. Keep the top-level value as your event ID column and drop `data.id`. Store the resource from its named field instead, which for Claude Managed Agents sessions is `data.session_id`. If the nested value overwrote the outer one, separate events about one session would look like duplicates.